**New to Workload Identity Federation: does `organization_id` go inside `authentication` in the profile JSON?**

No, it sits at the top level beside `workspace_id` and `base_url`. A profile is a configuration file read by the Claude SDK and the `ant` CLI. Here is a federation profile saved as `configs/production.json`:

```json
{
  "version": "1.0",
  "authentication": {
    "type": "oidc_federation",
    "federation_rule_id": "fdrl_...",
    "service_account_id": "svac_...",
    "identity_token": {
      "source": "file",
      "path": "/var/run/secrets/anthropic.com/token"
    }
  },
  "organization_id": "00000000-0000-0000-0000-000000000000",
  "workspace_id": "wrkspc_...",
  "base_url": "https://api.anthropic.com"
}
```

The `authentication` block holds the type, the federation rule ID, the service account ID, and the location of your identity provider's JWT. You may omit `authentication.identity_token`. The SDK then falls back to `ANTHROPIC_IDENTITY_TOKEN_FILE` or `ANTHROPIC_IDENTITY_TOKEN` from the environment.